Plugin marketplaces let owners on Claude Team and Enterprise plans distribute curated plugins across their organization. By creating one, an owner controls which plugins users see and use in three places: chat, Claude Cowork, and Claude Code. The Claude Code coverage applies to users who sign in to Claude Code with their Claude account.